Before each release, a QA engineer for a bike-share app wants the dispatch agent to run against the staging MCP server rather than the live one. So far she has kept two nearly identical saved agents and edited both by hand.

Agent configuration overrides in Claude Managed Agents (beta) remove the duplication. An override is supplied when the session is created, and it can replace the MCP servers of the agent that the session runs. The replacement also reaches that agent's `self` copies, the copies enabled by a `{"type": "self"}` entry in its `predefined_agents` list.

One boundary matters for her test. Agents that the dispatcher references by ID are unaffected by the override and continue to use the servers in their own definitions. A saved maintenance helper that declares the live server would therefore still be connected to it during the staging run.